**How to give a containerized Managed Agents worker enough time to stop**

This procedure is for self-hosted workers in Claude Managed Agents (beta) that run under Docker or an orchestrator. A stopping worker has to end any in-flight tool call and upload changed files to attached memory stores. Docker's default sends SIGKILL 10 seconds after the stop signal.

**1. Raise the limit.** Use 60 seconds, or 210 seconds for a Python worker. Replace `your-worker-image` with your own image name.

```bash
docker run --stop-timeout 60 your-worker-image

# Python worker
docker run --stop-timeout 210 your-worker-image
```

With an orchestrator, set its termination grace period to the same number of seconds.

**2. Confirm that SIGTERM and SIGINT cancel the worker.** The wiring differs by worker type:

- The `ant` CLI needs no setup. On either signal it cancels the running tool call, posts that call's error result and marks the work item `stopped`.
- An SDK worker that is its own process needs a signal handler from you, because `EnvironmentWorker` installs none. Cancel the worker inside that handler.
- An SDK worker embedded in a webhook server is canceled from the server's shutdown hook. It must leave the server's signals under the server's control.

**3. Stop with SIGTERM, and hold back any hard kill until the grace period has passed.**

**4. Clean up if a kill happened anyway.** A killed process skips teardown, and memory edits that had not synced are lost. If the worker's host is long-lived, delete the leftover store directory under `/mnt/memory/` before the next session attaches that store. Single-session sandboxes that are discarded afterward can skip this step.